Fatima, a junior developer at a logistics firm, has described a "do several things" tool to Claude and written the function that loops over its list. Claude requests it by name, but her dispatcher recognizes only the three older functions, so the loop is never reached.

The batch tool pattern in the Claude Academy course "Claude with Google Cloud's Vertex AI" needs one more edit. The main tool routing function must handle `batch_tool` next to the existing tools. In Python:

```python
def run_tool(tool_name, tool_input):
    if tool_name == "get_current_datetime":
        return get_current_datetime(**tool_input)
    elif tool_name == "add_duration_to_datetime":
        return add_duration_to_datetime(**tool_input)
    elif tool_name == "set_reminder":
        return set_reminder(**tool_input)
    elif tool_name == "batch_tool":
        return run_batch(**tool_input)
```

The last branch unpacks the input, so the `invocations` list reaches `run_batch`, the function that executes each listed call through `run_tool` and gathers the outputs.